The Claude Opus 5 system prompt is the prompt this model uses in two named places: claude.ai and the Claude apps. Its text is public and appears among the system prompts release notes of Claude Platform. The direct link, which ends in an anchor for this model, is https://platform.claude.com/docs/en/release-notes/system-prompts/overview#claude-opus-5. What the entry shows is tied to Claude Opus 5 on those surfaces.